After an acquisition, an identity architect manages two subsidiaries. One signs in with Microsoft Entra ID and the other uses a different identity provider. Both reach Claude through an LLM gateway, and she hopes to give all staff the operating system's account picker in Claude Desktop on 3P.

Only the Entra subsidiary can have it. For the LLM gateway, Amazon Bedrock and Workforce Identity sign-in flows, the OS identity broker (the built-in Microsoft sign-in component on Windows and macOS) is available only when the identity provider is Microsoft Entra ID. The `issuer` in `inferenceGatewayOidc`, `inferenceIdpOidc` or `inferenceVertexWorkforceOidc` must have this form:

```text
https://login.microsoftonline.com/TENANT_ID/v2.0
```

For the Entra subsidiary she puts its tenant ID into the `issuer` of `inferenceGatewayOidc` and sets `inferenceGatewayOidcAuthFlow` to `broker`. The other subsidiary's issuer does not have that form, so its gateway sign-in cannot use the broker.